The Team plan gives admins control over the quiz, translation, and link cards that the Claude apps for iPhone and Android can show in their answers. An admin can turn the cards off, and does so with the same setting that is used for these cards on the web. Anthropic stated this in its claude.com changelog entry on the mobile cards.